Players of a chess-coaching app say some explanations contradict the board. The engineer opens a trace hoping to read the exchange and sees only durations and token counts.

Claude OpenTelemetry tracing puts model prompts and responses into spans (the steps of a trace) only in Full content mode. The mode is not account-wide: every destination has one, and so does every Anthropic SDK client. She chooses **Full content** when adding a destination, and uses the value `content` when configuring an SDK client. Anything left at the default stays on Metadata only.

One check comes with the change. Once the conversation text arrives, her observability platform stores it according to that platform's own access and retention settings, so she should confirm those settings satisfy her organization's requirements.